Before signing its first enterprise deal, a recipe-development app wants to confirm that a buyer's request is possible today. The buyer wants safety data kept in a bucket outside Anthropic, and the app runs on Claude Sonnet 4.6 through the Claude API.

Enterprise Frontier Safeguards (EFS) covers this request. It sends encrypted copies of prompts and responses to a bucket that the app's company or its customer holds. For customer traffic, EFS is in beta and works on select models only, so the team checks its model first. Claude Sonnet 4.6 is supported in beta on the Claude API's Messages API. On Amazon Bedrock, only Claude Fable 5.2, Claude Fable 5.1 and Claude Fable 5 are listed.

The main setup steps in Anthropic's guide for platforms are written for Claude Platform, so they apply to this app directly. The company also needs Anthropic's approval to offer EFS.